**Charting a process that was never written up neatly**

A procedure may exist only as a few scattered emails, some bullet lists, a narrative description or a set of step-by-step instructions. Polishing the formatting first is unnecessary; uploading what exists is enough. Claude extracts the structure from such material, finding where decisions occur, which workflows run in parallel and which steps depend on conditions. The mapped process can be revised and refined through further conversation.